**Python SDK, `claude-opus-5-6`. Where in my code does the refusal check go?**

Directly after the call, ahead of any use of `response.content`. A refusal, meaning a request that a safety classifier declined, comes back from the Claude API as a normal response, so you branch on `stop_reason`:

```python
client = anthropic.Anthropic()

response = client.messages.create(
    model="claude-opus-5-6",
    max_tokens=1024,
    messages=[
        {"role": "user", "content": "How does SQL injection work, and how do I stop it?"}
    ],
)

if response.stop_reason == "refusal":
    details = response.stop_details
    explanation = details.explanation if details else None
    print(explanation or "This request was declined.")
else:
    for block in response.content:
        if block.type == "text":
            print(block.text)
```

The refusal branch guards against two gaps: missing details and an empty explanation. In either case it prints the default sentence. Content is read only in the `else` branch, which prints text blocks alone, so partial output from a refused request never reaches the user.